On a very long agent task, a developer can ask Claude for four things: plan the work clearly, spend the entire output context on the task, avoid running out of context while significant work is still uncommitted, and keep going systematically until the task is complete. The aim is for Claude to wrap up each component efficiently before it turns to the next one. Anthropic's guidance for multi-window workflows calls this encouraging complete usage of context.